A data engineer starts a long automated job at noon and finds at five o'clock that the whole result rests on a bad guess made at the very beginning. She wants to know why nothing flagged it.

Yusuke Kaji of Rakuten described this problem in Anthropic's July 2026 article. In his experience, before Claude Fable 5, running an agent unattended on a multi-hour task was a gamble. "If they choose the right path in the first step, everything is fine," he said, but with a wrong first direction "the agent spends significant time to fix the path, or even fails to reach the destination." One early wrong assumption could burn a five-hour or full-day run unless a person checked in.

The failure mode was a lack of self-verification. Any model can misstep, but earlier models did not check their work as they went, so the error went unnoticed and compounded.